**Q: In-house, defense side. Demand letters mostly land on my desk; I rarely send them. Which litigation-legal skill do I want?**

You want `demand-received`. The demand-draft skill in the claude-for-legal litigation-legal plugin routes in-house defense practitioners who receive demand letters more than they send them to `demand-received`, which handles the inbound-triage case. The demand-draft skill covers the other direction: it turns a completed intake into an outgoing demand letter in which the sender asserts a claim. Defense users can still run it for something like a counter-demand or a demand for contribution, in which case it confirms the posture before drafting.